**No reviewer for Claude's content record**

An organization on Claude Enterprise may have no review process for conversation records and no plan to build one. It can postpone recording, provided it documents what would trigger switching recording on. Anyone who later asks what was said or shared during the postponed stretch will find no content record covering it. The feature being postponed is the Compliance API, and this option is to leave it off with the condition for enabling it written down.